A developer tests a connector's sign-up from a Claude mobile app and gets no prompt to use a Claude account. That result is expected, since people on the mobile apps are among those who are never shown it, as are members of Claude Enterprise organizations. If nobody at all gets the prompt, the developer should check whether Anthropic has been asked to enable it for the listing. The prompt is the **Continue with Claude** dialog box in signing in with Claude (beta).